# Worked example: tracing Claude for Outlook traffic on two sign-in paths

An IT admin pilots Claude for Outlook with two test users. One signs in with a Claude account. The other connects through the company's LLM gateway, which offers Claude Opus 4.7. Outlook on a third-party path needs Claude Opus 4.7 or later, or Claude Sonnet 5 or later.

**Step 1: consent.** The admin opens the Microsoft Graph consent link and checks that the prompt names Claude for Office, client ID `c2995f31-11e7-4882-b7a7-ef9def0a0266`, from verified publisher Anthropic, PBC. This single multi-tenant Entra application accepts accounts in any organizational directory and serves both admin consent and Nested App Authentication, the mechanism by which Office brokers the Graph token to the add-in.

**Step 2: sign-in capture.** The Claude account user's add-in frame calls `claude.ai/v1/oauth/device_authorization` and `claude.ai/v1/oauth/token`. The capture of that sign-in shows no request to `pivot.claude.ai/auth/callback`. Graph requests head directly to `graph.microsoft.com`, bearing a token from `login.microsoftonline.com` that never transited an Anthropic domain.

**Step 3: inference routing.** The first user's add-in connects directly to Anthropic. That would change if the user signed in to an organization that manages the add-ins from the Enterprise Admin Console, and such members also get the third-party feature set. The second user's inference requests go to the company's infrastructure, where IT decides how they're routed and logged.

**Step 4: everyday tasks.** Both users can chat about an email and read, search and triage the mailbox and calendar. The same parity holds in the other Claude Office add-ins for chatting with a spreadsheet, deck or document, and for reading and editing cells, slides, formulas and document text.